**Questions and answers: modes, resolution and multiple videos in the Zoom Video SDK for Web**

The answers below come from the Video SDK Web reference in the partner-built Zoom plugin for Claude, part of the anthropics/knowledge-work-plugins repository. The SDK lets developers build custom video applications in the browser.

**Which rendering options exist?**
There are four: WebRTC mode, WebAssembly mode, canvas rendering and video element rendering. WebRTC mode is described as direct streaming.

**Which mode is the default?**
WebAssembly mode is the default. WebRTC mode is enabled with an option when the client is initialized:

```javascript
await client.init('en-US', 'Global', {
  patchJsMedia: true,
  webrtc: true
});
```

**Can every session reach 1080p?**
The resolution tier depends on session size. The reference lists up to 1080p for 1:1 calls and up to 720p for small groups. For larger sessions it lists resolution as adaptive.

**How does an application learn whether gallery view will work?**
It asks the media stream, which `client.getMediaStream()` returns once the client has joined. The method `isSupportMultipleVideos()` checks whether gallery view, a layout of several videos at once, is possible.

**How does it learn the number of videos it can show?**
A second stream method, `getMaxRenderableVideos()`, returns the maximum number of renderable videos. The two calls appear together like this:

```javascript
const multipleVideosSupported = stream.isSupportMultipleVideos();

const maxRenderable = stream.getMaxRenderableVideos();
console.log('Can render up to', maxRenderable, 'videos');
```